**Two risky pairings of input and power**

On Claude Managed Agents (beta), some combinations let outside text steer consequential actions. One is an agent that browses webpages or search results while also able to write files or change records. The remedy is to disable the web tools or confine them to sites you run or trust. Another is an agent that processes uploads, emails or tickets while able to run commands with a credential. Here a single-purpose custom tool should take the place of `bash`, and where the shell is unavoidable, its permission policy should be `always_ask`.